**`usage.active_seconds` in a Claude Managed Agents session**

`usage.active_seconds` is an optional number (format double) in the session object that the Claude Managed Agents beta returns from Create Session, `POST /v1/sessions`. It accumulates the seconds during which at least one of the session's threads was in running status. The session's runtime cost is priced on this duration. The field belongs to the `usage` object, next to the token counts, and the documented response for Create Session shows it with the value `0`.